**`helm upgrade` for `cma-sandboxes`**

`helm upgrade` moves a release of the `cma-sandboxes` chart, which runs self-hosted Claude Managed Agents sandboxes on Kubernetes, to a newer version. It takes the newer release's version and the settings file the release already uses. Once it finishes, run `preflight` again, built from that newer release's tag. Image digests or an `image.tag` held in the settings file have to be moved to the newer release's values. On EKS, any release after the first adds `--set runtimeClass.create=false`.

```sh
helm upgrade cma oci://us-docker.pkg.dev/anthropic-public-registry/sandboxes/charts/cma-sandboxes --version <newer version> --namespace cma -f cma-values.yaml --wait
```